**I learn best from working code. In Python, what would a Claude Managed Agents agent look like that fans out over a pile of contracts but handles one or two alone?**

Enable dynamic workflows (background runs of many agents in phases) and let the `system` prompt draw the line:

```python
agent = client.beta.agents.create(
    name="Contract Reviewer",
    model="claude-opus-5-6",
    system="You review contracts. When you're asked to review more than a few contracts, start a workflow run that reads them in parallel and combines the findings. Review one or two contracts yourself, without a run.",
    tools=[{"type": "agent_toolset_20260401",
            "default_config": {"permission_policy": {"type": "auto"}},
            "configs": [{"name": n, "enabled": False} for n in ("web_fetch", "web_search")]}],
    multiagent={"type": "multiagent_20261001", "workflows": {"type": "enabled"}},
)
```

The toolset uses the `auto` permission policy with both web tools off. The Python SDK needs 1.13.0 or later for these types and sets the `managed-agents-2026-04-01` beta header itself. Give the session a budget. Amazon Bedrock doesn't accept this `multiagent` type.